A documentation-translation agent on Claude Managed Agents has stalled midway, waiting for someone to approve a tool call. The developer has started writing a throwaway script to print events and post replies, just to unblock it and correct a glossary term.

The `ant` CLI has a command for this. Version 1.32.0, announced on September 10, 2026, added:

```bash
ant beta:sessions connect
```

It attaches your terminal to a Claude Managed Agents session. From there the developer can follow the session live, send messages such as the glossary correction, and allow or deny tool calls that are waiting for approval.

For a graphical view, add the `--web` flag. The CLI then serves the Claude Console's session viewer locally and opens the session there instead of in the terminal. If the command is missing, check that the installed `ant` isn't older than 1.32.0.